**Q: I'm new to Claude Managed Agents. When I look at a session, how do I tell whether its agent is allowed to spawn threads of its own?**

The type that answers this in the Claude Managed Agents beta Sessions API is `BetaManagedAgentsSessionMultiagentSubagents`. It records whether the agent can spawn session threads, and it takes one of two forms, told apart by the `type` field.

If the value is a `BetaManagedAgentsSessionMultiagentSubagentsEnabled` object, `type` is `"enabled"` and the agent can spawn session threads. If it is a `BetaManagedAgentsMultiagentSubagentsDisabled` object, the agent cannot spawn them, and the object carries only its type:

```json
{"type": "disabled"}
```

The two names are not parallel: the enabled object's name contains `Session`, and the disabled object's name does not.